**Decision guide: classifying an unmatched record in data-consolidate**

Step 6 of the data-consolidate skill (Claude for Manufacturing plugin) deals with records that failed to join. Each goes into one of eight mismatch classes defined in `reference/mismatch-classes.md`, and each class is reported separately with counts and example rows.

**Start with the date window class.** It explains most large mismatch counts. Reporting the other seven classes on top of a window gap that nobody noticed sends someone chasing problems that do not exist.

**Is the record a routing for a part that the item master does not hold?** It is an orphan, class 1, and is named *routing with no matching part*.

**Is it a routing written for a different revision from the one being quoted or held as current?** It is a *routing revision mismatch*, class 4. For routings this class has no automatic fix. Stripping the revision would make the record join, but the new revision would then be priced on the old revision's operations.

**Does the record look one-sided?** Before assigning Class 6, the skill checks whether another source records the very activity whose absence made the record one-sided. Take a production work order with no output: a nonconformance report (NCR), inspection rows or a lot that cites it would be such evidence.

- Where the evidence exists, the record remains Class 6 but gains `contradicted_by`, which names the contradicting source and record. Every consumer of the dataset treats it as an exception.
- Where the only related activity is downtime or maintenance on a machine with no production, nothing has been contradicted.